A team moving toward a single agent loop can get a baseline on its task-completion eval without rewriting any specialist, Anthropic says in "Building agents: When to fold subagents into your main agent loop." The same arrangement permits one response schema across specialists, checking of their conclusions against real data by the main agent, and a smaller input to any final synthesis. The main agent stays in charge of the user conversation, and a full handoff of that conversation is advised only if a subagent must speak to the user itself. This first step is having the main agent call subagents as tools.